Kepler, a financial analysis plugin for Claude, returns verified figures, according to its listing in the Claude marketplace. The listing says that every number is traced back at three levels of detail: the source document, the page and the line item. These figures concern public company financials and come from SEC filings, earnings transcripts and market data.